Language detection in the `claude-api` skill happens without any input from the developer. The skill, an open-source Agent Skill that equips Claude with reference material for the Claude API and Claude Managed Agents (beta), examines the files in a project and loads the documentation for the language it finds. Examples of such files are `requirements.txt` for Python, `tsconfig.json` for TypeScript and `go.mod` for Go. When a project uses more than one language, Claude asks the developer which language applies.